**My chat loop saves only Claude's text replies into the history. Now that I've added the advisor tool, is that still fine?**

No. With the Claude API's advisor tool (beta `advisor-tool-2026-03-01`), where the request's model consults a second model, a response can contain `advisor_tool_result` blocks that hold the outcome of the consultation. In a multi-turn conversation, append the full `response.content` to `messages` for the next turn, with those blocks left in. In Python:

```python
messages.append({"role": "assistant", "content": response.content})
```

This applies even when you can't read the advice. A Claude Opus 5.6 advisor, for example, returns its payload under `encrypted_content`, which your code can only replay. Extracting the text and discarding the rest would drop those blocks, so store the whole content list.